**Q: I figured `policy_attestations` on beta user profiles would work with no extra setup in the Java SDK, since the resource doesn't send a beta by default anymore. Am I missing something? Also, how do I take one back?**

You need to pass a beta value yourself. When version 3.18.0 (2026-12-07) of the Anthropic Java SDK added `policy_attestations` to beta user profiles, both reading and writing it required the beta value `platform-efs-attestation-2026-11-05`. The resource stopped sending any beta value by default in that release, so it is not supplied for you.

Each value in `policy_attestations` is an object, or null to withdraw it, so null is how you take one back. The eligibility list methods (list, retrieve, download) differ: they send `platform-efs-attestation-2026-11-05` themselves.